Automated exploration and discovery is the opening phase of AI-assisted COBOL modernization as Anthropic describes it. AI starts by reading the entire COBOL codebase and mapping its structure. It identifies program entry points, traces execution paths through called subroutines, maps data flows between modules, and documents dependencies that span hundreds of files. Workflow documentation comes out of the same analysis: by following data from input to output, AI can produce diagrams and written descriptions of the system's processing pipelines.